The Meeting SDK Signature Playbook is a reference file inside the meeting-sdk skill of the Zoom plugin, a partner-built Claude plugin for planning, building and debugging Zoom integrations. The plugin lives in the GitHub repository anthropics/knowledge-work-plugins. The playbook's opening claim is that most Zoom Meeting SDK "join failed" issues reduce to signature generation or mismatched inputs. It follows that claim with rules for signatures, the typical payload fields, common failure modes and a Web-specific warning about the passcode key.